Fatima, a release manager, wants her morning Slack summary to follow one extra instruction for a few weeks. She knows she will forget to remove it afterwards.

The daily-brief quickstart in `anthropics/claude-quickstarts`, a scheduled Claude Managed Agents agent, has a Temporary rules section in its preferences file for instructions that expire. Each one uses the format `until <date>: <rule>`, and the agent drops a rule after its date. The template `preferences.example.md` starts with no rules and shows the format:

```
## Temporary rules

- None. (Format: `until 2026-10-01: <rule>`. The agent drops a rule after its date.)
```

Fatima writes `until`, her end date in the style of `2026-10-01`, a colon and then her instruction. She makes the edit in the Console or with `scripts/seed-preferences.sh`, and the next run follows it.